**Decision guide: should you run a Claude survey, and how should you aim it?**

*First, is a survey the right tool?* If you need to know how much your team uses Claude, usage analytics already show that. If you need to know what people actually do with Claude and what blocks them, run a survey: short in-product questions whose aggregated answers you review in the Admin console.

*Second, can your organization use it?* Surveys are in beta for Enterprise plans. If your organization uses customer-managed encryption keys (CMEK), the answer during the beta is no. CMEK protections are described as coming soon.

*Third, who should be asked?*

- For an organization-wide picture, choose all members.
- For one department or team, choose the group that corresponds to it. Groups are the way a survey gets narrowed.
- For several departments at once, select more than one group.
- To look at your organization's group settings while setting the audience, click "Manage groups".

*Fourth, where should it appear?* The choices are Cowork, Chat, or both. A survey about how people use Cowork can be limited to Cowork, one about conversations can be limited to Chat, and a general survey can run on both.

*Finally, is your organization regulated?* Regulated customers, HIPAA customers included, should not put regulated data such as PHI (protected health information) into survey responses. Take that into account before you ask questions that invite people to describe their work in detail.